# Troubleshooting: "Files or downloads the validator couldn’t inspect"

**Where it appears:** the validation report in the developer portal, for a plugin submitted to the Claude plugin directory.

**Result:** the version is held for a reviewer. The file checks cover everything in the plugin folder (the one holding `.claude-plugin/plugin.json`), images and documents included.

**Cause 1: a file is too large.** Any file other than an image or a font has to stay under 256 KiB. Sort the folder by size and shrink or remove what exceeds that.

**Cause 2: there are too many files.** The ceiling is 512 files; a plugin with exactly 512 passes.

**Cause 3: a binary of an unaccepted kind.** The directory accepts text files (SVG among them), font files, and complete images in PNG, JPEG, GIF or WebP format. A `.zip`, a `.pdf`, an `.ico` or a compiled executable triggers the hold.

**A related finding: Bundled MCP server not inspected.** An MCP server packaged as a `.mcpb` or `.dxt` bundle has its own title in the report and is also held. When the bundle is fetched from a URL, the result is a block, which has to be fixed before submitting. Replace the bundle with a declaration that uses `command` and `args`, or one that uses `url`.

**If the plugin carries its dependencies:** code that is shipped to avoid a package install belongs in the plugin as source or as a bundled file, not as a `node_modules` folder. That bundled file is neither an image nor a font, so the 256 KiB limit applies to it as well.